**Q: Does the deal-tracker skill in Anthropic's investment-banking plugin just mark milestones as done or not done?**

It records more than a yes or no. In the deal-tracker skill from anthropics/financial-services, every milestone row has four fields beside the milestone name: Target Date, Actual Date, Status and Notes. Status takes one of four values, which are On Track, At Risk, Delayed and Complete. Because the target date and the actual date are separate columns, a row such as "Management meetings" shows both when it was planned and when it took place. The Notes column holds any comment on that milestone.